**Do session threads support live previews too?**

*We run multiagent sessions on Claude Managed Agents. I assumed event deltas were a session-stream-only feature. True?*

That's mistaken. Each session thread in a multiagent session has an event stream of its own, and it accepts the same `event_deltas[]` query parameter as the session-level stream. This parameter opts a connection in to incremental previews. The values match as well: `agent.message` and `agent.thinking`, with the parameter repeated once per type. The thread endpoint is `GET /v1/sessions/{session_id}/threads/{thread_id}/stream`. Managed Agents is in beta, so send the `managed-agents-2026-04-01` beta header. The thread endpoints return a 404 when a request has no managed-agents beta header.